Halfway through a long practice dialogue in her Spanish-tutoring app, a developer turns down how hard Claude works, lets the conversation continue, and compares the cost of the turns before and after the change. The cheaper setting doesn't look as cheap as she expected.

Her test method is the problem. The setting she changed is the effort parameter on the Claude API, which governs how much thinking, tool calling and self-verification the model does. Changing top-level effort in the middle of a session invalidates the prompt cache, the feature that cuts spend on repeated context. The two halves of her conversation therefore aren't a fair comparison.

The fix is to give each effort level its own session. She picks two or three levels, takes a sample of real tutoring conversations, and runs each level from start to finish in a separate session before comparing scores and costs.